# How to report the status of an MCP roadmap item

When a colleague asks whether the Model Context Protocol (MCP) "is getting" a feature, the roadmap last updated 2026-11-16 supports several different answers. Its priority areas include "Agent Identity and Enterprise-Ready Security" (area 3), "Improved Primitives" (area 4) and "Improved SDK Developer Experience" (area 5).

**Step 1: state the general caveat.** Everything on the roadmap is current thinking rather than a firm commitment. Priorities may shift, and an item may be deferred or delivered differently than described.

**Step 2: check whether the item is a listed deliverable.** Demonstrating Proof of Possession (DPoP) is one. The Agent Identity Working Group is to finalize its specification and concentrate on widespread adoption. An accurate report adds that the group is still forming during this roadmap period.

**Step 3: check whether it is only being discussed.** Human-presence attestation, a way to tell interactive clients apart from headless agents, belongs here. It may come into scope as the Agent Identity Working Group forms, but it isn't among the deliverables. Describe it as "under discussion".

**Step 4: check whether an existing feature is being questioned.** Content annotations are already in the MCP specification, where they declare the intended audience and priority of a piece of content. The Core Primitives Working Group has a deliverable named "primitive annotations", and the outcome could go either way. Applying the annotations to tool results and resources could clear up the visibility confusion described in SEP-2200, a Specification Enhancement Proposal. On the other hand, most implementers have not adopted them, and deprecation should be considered if they aren't useful.